Turning the level down is only half of the search when tuning a Claude model for speed. The test should also go up from the default. Going up has a price: each task may cost more, and that added cost per task has to be counted against the cost limit. This two-sided test on the Claude API is the effort sweep, effort being the setting for how many tokens the model spends.